**Troubleshooting ACH payments on self-serve Claude Enterprise**

These entries apply to organizations that bought the Claude Enterprise plan online (self-serve) and pay by ACH bank transfer. On self-serve plans, usage is funded by credits purchased upfront.

**The plan is still inactive after signup.**
With ACH as the payment method, activation depends on Anthropic receiving the money. That can take as long as five business days, so an inactive plan within that window is expected behavior.

**Credits were purchased, but the account doesn't show them.**
An ACH organization may buy credits by ACH, in the same way that it pays subscription invoices by ACH. The credits are held back until the payment settles, and they are added to the account at that point.

**Auto-reload for credits can't be set up.**
ACH payments don't support auto-reload. Adding a credit card to the account is the way to set it up.

**An invoice appeared after seats were added.**
Raising the seat count causes Anthropic to generate an invoice for the extra seats. Unlike initial activation and credit purchases, this case involves no waiting period: the added seats can be used immediately.

| Action by an ACH organization | When it takes effect |
| --- | --- |
| Initial plan purchase | When Anthropic receives payment, up to five business days |
| Credit purchase by ACH | When the payment settles |
| Seat increase | Right away, with an invoice generated |